To show your approval logic which MCP server a tool belongs to, a C# client of Claude Managed Agents (beta) passes a combined label, server name then tool name, along with the call's input. Both names come from `BetaManagedAgentsAgentMcpToolUseEvent`. That event, like `BetaManagedAgentsAgentToolUseEvent`, needs an answer only if `e.EvaluatedPermission?.Raw()` equals `"ask"`; for other values the loop sends nothing. `Approve` here is a function you write.

```csharp
if (e.Value is BetaManagedAgentsAgentMcpToolUseEvent call && e.EvaluatedPermission?.Raw() == "ask")
{
    bool allowed = Approve($"{call.McpServerName}/{call.Name}", call.Input);
    BetaManagedAgentsEventParams reply = new BetaManagedAgentsUserToolConfirmationEventParams
        { ToolUseID = call.ID, Result = allowed ? "allow" : "deny" };
    await client.Beta.Sessions.Events.Send(session.ID, new() { Events = [reply] });
}
```